**Q: I filled in `coworkEgressAllowedHosts`, so Claude can only open those sites anywhere in the desktop app. Correct?**

Only partly. In Claude Desktop on 3P, the deployment that sends inference through a third-party provider you configure, `coworkEgressAllowedHosts` governs web fetch in Cowork and Chat. In those two, fetch reaches only the hosts on your list, so users may find that Claude can open approved sites and nothing else.

Code is the exception. There, the list doesn't block fetches to other hosts, so don't count on `coworkEgressAllowedHosts` to restrict what web fetch reaches in Code.